**The prefix check error message on Claude Fable 5.2**

A failed prefix check, caused by editing `system`, `tools` or earlier messages and then resending thinking blocks, gives a 400 error on Claude Fable 5.2 that points at the offending block:

```text
messages.5.content.0: Invalid `signature` in `thinking` block. The block is bound to a different conversation.
```

The full message goes on to offer two remedies. One is removing the block. The other is setting `thinking.block_binding.prefix_mismatch_behavior` to `"drop_block"`, which needs `thinking-binding-controls-2026-08-01` in the `anthropic-beta` header. Sending an identical body again doesn't clear the error.